B2 keeps its label after another push and the following finding becomes B3, because earlier findings retain their names, proven or unproven, and numbering resumes where it ended. Merging into the branch does not disturb them. A force push preserves them only while some commit the crew marked remains in the pull request, and one that rewrites all marked commits sends the crew back to the start. The bug hunting agent also learns what has been filed, which points it toward new bugs. These rules belong to the pull request review crew in anthropics/claude-quickstarts.